A platform engineer at a private bank has been asked to get an automated pre-meeting briefing running by Friday. He has cloned Anthropic's anthropics/financial-services repository and is sitting in `managed-agent-cookbooks/meeting-prep-agent`, wondering what has to be set before he runs anything.

The Meeting Prep Agent template needs three environment variables: his Anthropic API key in `ANTHROPIC_API_KEY`, plus `CRM_MCP_URL` and `CAPIQ_MCP_URL` for the CRM and CapIQ connectors. With those exported, he runs the deploy script from the template's directory:

```bash
export ANTHROPIC_API_KEY=sk-ant-...
export CRM_MCP_URL=... CAPIQ_MCP_URL=...
../../scripts/deploy-managed-agent.sh meeting-prep-agent
```

The relative path `../../scripts/` assumes he is inside that directory. The script uploads skills, creates the leaf workers, and sends `POST /v1/agents` with the resolved config.